The Resend connector, Resend's MCP server in the Claude marketplace, can create, list, get, update and remove contacts. It also manages each contact's segment memberships and topic subscriptions, and it handles CSV contact imports. Custom contact properties, which are custom attributes on contacts, are supported, and the connector can create, list, get, update and remove them. Related tools include `create-contact`, `get-contact`, `add-contact-to-segment` and `create-contact-property`.